Skills in Claude are packaged instructions and reference files that teach Claude how an organization does a specific task. An example is "draft a grant report in our format." On Claude Team and Enterprise plans, Owners decide who in the organization can create skills, who can share them and who can publish them.